**The iOS Simulator pane and testing on hardware**

The iOS Simulator pane in Claude Code Desktop (public beta, macOS) works with simulated devices, and Claude has no control over a physical iPhone or iPad. Hardware testing therefore goes through you. Run the app on the device from Xcode yourself, then give Claude something to work from: either describe what you see on the device, or attach a screenshot to the conversation.